Henrik, a finance-minded platform administrator, keeps custom price settings for Claude Code and for his company's gateway. He wants to enter cache write prices in finer detail without rewriting the settings he already has.

Claude Code 2.1.334 added new keys in both places, spelled differently in each.

In `modelPricing`, the new keys are `cacheWrite5m`, `cacheWrite1h` and, for Haiku 5.5, `longPrompt`.

In the gateway's `pricing.overrides`, they are `cache_write_5m`, `cache_write_1h` and `long_prompt`.

Henrik uses the camel-case names when he edits `modelPricing` and the names with underscores when he edits `pricing.overrides`. He doesn't have to migrate anything on upgrade, because the old keys still work. His existing entries can stay as they are while he adds the new ones.